**Testing an automation step by step before publishing**

Checking each step of an automation against real data, and publishing once it works, is something Claude can do for multi-step automations that combine triggers, actions and branching logic. Softr, the AI app builder, calls these automations workflows, and Claude builds them in a user's workspace by way of the Softr connector.